**Q: I'm new to this and just came across Clear Street MCP while browsing plugins for Claude. What would a person actually do with it?**

The Clear Street listing in the Claude marketplace suggests four uses. You can research opportunities, analyze how your portfolio has performed, assess risk scenarios, and, in the listing's words, "evaluate sophisticated trading opportunities and hedging strategies." These are the listing's own claims about the plugin. It ties them to the data that Clear Street MCP provides: your Clear Street account information, such as balances, positions and portfolio history, together with real-time market data and finance news. All four uses are described with verbs of study: research, analyze, assess and evaluate.